A veterinary group's dashboard reads a single "messages" number per employee, and the number has started jumping around. One practice manager chats with Claude for an hour and then asks it to create a rota file, and only part of that day's talk appears.

The dashboard reads one of two objects. In the List User Activity endpoint of the Claude Enterprise Analytics API, `chat_cowork_unified_metrics` holds `chat` and `sessions`. Under the session rule of November 20, 2026, which reached chats gradually, messages counted in `chat` before the session started and in `sessions` after. Creating the file started the session. `message_count` could be higher or lower in each object, so the dashboard should read both.

In most chats, `connectors_used_count` and `distinct_connectors_used_count` split the same way. Added up across both objects, each could be higher or lower.